Working out why a court rejected a filing once took hours of an employee's day at the legal document delivery company ABC Legal; a diagnosis now reaches Slack in about a minute. The rejection itself triggers an agent, which goes through the job details and checks them against the court's rules before posting. Anthropic's August 17, 2026 customer story on ABC Legal's Claude Managed Agents calls it the eFiling Rejection Diagnoser.